Repeated fallbacks in one chat can have a simple cause: the request that was first flagged is still in the conversation, so Claude Sonnet 5.6 or Sonnet 5.5 may flag it again and hand it to another Sonnet model. Rewording that earlier message before trying again often resolves the loop. An edit and retry is also the remedy when the fallback model refuses too, which can happen because that model carries safety systems of its own. To get back to Sonnet 5.6 or Sonnet 5.5 whenever desired, the user selects it in the model picker.